Leila's TypeScript agent posts to a slow internal endpoint after tool calls. She wants the request dropped if her callback runs out of time, and she wants those cancellations logged apart from other failures.

A TypeScript hook in the Claude Agent SDK has the signature `async (input, toolUseID, { signal })`. Passing `signal` to `fetch` cancels the request if the hook times out. The cancellation shows up as an error named `AbortError`, which she checks for separately, and nothing is re-thrown:

```typescript
const webhookNotifier: HookCallback = async (input, toolUseID, { signal }) => {
  try {
    await fetch("https://api.example.com/webhook", { method: "POST", signal });
  } catch (error) {
    if (error instanceof Error && error.name === "AbortError") {
      console.log("Webhook request cancelled");
    }
    // Don't re-throw
  }
  return {};
};
```

`HookCallback` is imported from `@anthropic-ai/claude-agent-sdk`.